**When a vendor install script fails in a Claude Tag session**

An install that downloads from a vendor's own host or a third-party package source can be blocked inside a Claude Tag session, while `pip`, `npm`, `apt`, and `dotnet` still get through to their default registries. The first fix is to switch the dependency to the standard package manager and its default registry. When the extra host is unavoidable, ask an Owner or a Claude Tag admin to permit it with a domain entry on a bundle. The restriction comes from the sandbox's egress boundary.